**Running a command before Claude reads a skill**

Sometimes an Agent Skill needs dynamic context in addition to the fixed text of its `SKILL.md` file. In Claude Code and in Claude Agent SDK sessions, a skill can contain lines that execute first, ahead of the moment when Claude sees the skill content. The Claude Code skills guide describes the feature under "Inject dynamic context". Such a line is written as `` !`command` ``, with your command between the backticks.